`instagram-insights-data-quality` is the validation skill in Instagram Insights – Automations.app, a plugin in the Claude marketplace that analyzes Instagram analytics for professional accounts. Its listing names five things that the skill validates: Instagram Insights exports, authorized API fields, permissions, freshness and metric definitions. It is one of the plugin's nine read-only skills.